The rating service for an insurance startup's chat assistant will not be ready until next month, but the developer has a demo on Friday. A stand-in function lets the whole client-side tool use flow with Claude run in the meantime.

Anthropic's customer support agent guide keeps three things in `config.py`: the model name, a `TOOLS` list holding the `get_quote` tool definition, and a stub implementation in Python.

```python
import time

MODEL = "claude-opus-5-6"


def get_quote(make, model, year, mileage, driver_age):
    """Returns the premium per month in USD"""
    time.sleep(1)
    return 100
```

The stub waits 1 second to simulate a delay and returns a fixed monthly premium of 100 USD whatever the vehicle or driver, so demo figures are placeholders. When the rating service ships, the developer replaces the function body with a call to an HTTP endpoint or a database. The chatbot code imports `MODEL`, `TOOLS` and `get_quote` from `config.py`.